**Keeping state across MCP tool calls without sessions**

Some Model Context Protocol (MCP) servers need a later tool call to build on what an earlier one did. Protocol-level sessions cannot supply that link on Streamable HTTP, because revision 2026-07-28 of the specification removed them (SEP-2567). The server instead mints a value itself, and that value travels explicitly among the regular arguments of a tool call. The specification's term for such a value is a server-minted handle.